**Questions from a platform team: Claude Managed Agents sandboxes in our own Kubernetes cluster**

*We operate Kubernetes and want to host Claude Managed Agents sandboxes ourselves. Did Anthropic ship anything for that?*

Yes. The sandboxes component of the `anthropics/anthropic-cli` repository covered this case in version 0.1.0, dated 2026-11-06. That version introduced a dispatcher, a sandbox image and a Helm chart (the package format that Helm installs into a Kubernetes cluster), all intended for running Claude Managed Agents self-hosted sandboxes on Kubernetes.

*Where were the artifacts published?*

Google Artifact Registry was the destination named in the 0.1.0 release. A team looking for the published images or the chart from that version should look there.

*Was the Helm chart published separately from the images?*

The chart went to the same registry service. The 2026-11-06 release placed the Helm chart in Google Artifact Registry together with the container images.

*How many images should we expect from 0.1.0?*

Three images were published: one for the dispatcher, one for the sandbox, and a sandbox source image. Counting the Helm chart, the release published four artifacts in total.

*Which version number do we cite in our internal notes?*

Cite 0.1.0 of the sandboxes component in `anthropics/anthropic-cli`. Both the Kubernetes pieces (chart, dispatcher, sandbox image) and the Google Artifact Registry publication were recorded as features of that version on 2026-11-06.